If the public projects in a Claude Enterprise organization have all become private, and members who were never added to them have lost access, that matches the effect of one setting being turned off. The change applies to existing projects as well as blocking new public ones, and the affected projects remain private even after the setting is enabled again. The setting in question is "Public projects".